A person who opens an artifact from your Claude profile (a beta feature on Ultra plans) as a visitor has no way to add, alter, or delete the data it saves. Shared cursors, multiplayer, and similar live features won't function for them, and Claude doesn't show you who they are. Changing the saved data is possible for the people you invite, whose additions can appear on your profile and who can bring in more people with the same access. Claude calls these invited people Editors.